An energy utility's reporting job pairs each team's Claude caps with the company-wide ones by comparing label text such as "Claude Opus 4.x". Labels are a poor join key, because the Rate Limits API's `display_name` is for display only and might change. The examples for this Admin API feature show two identifiers that line up instead.

First, a workspace entry's `rate_limit_id` equals the `id` of its organization entry: `rlt_016qriyigbdebqkzhMujdHkX` appears in both for the Opus 4.x group. Second, both entries have the same `group.id`, here `rlg_01Kd5wMv8nSq2LcXy6tRfJ4b`. Either one links a result from `/v1/organizations/workspaces/{workspace_id}/rate_limits` to a result from `/v1/organizations/rate_limits` within one organization. Should the job ever span several organizations, `group.id` is the one to use: it is identical in every organization and never changes, while the entry's own `id` differs per organization.